When a Managed Agents agent is read through Anthropic's Terraform provider, its tools are reported under three nested variants. Their exact names are `mcp_toolset`, `custom` and `agent_toolset_20260401`, and none of them can be set from configuration because they are read-only. The attribute that contains them is the `tools` list of the `anthropic_beta_agent` data source.